**`allowUnixSockets` or `httpProxyPort` having no effect**

When `httpProxyPort`, `allowUnixSockets` or a similar sandbox setting has no effect in Claude Code, check where it is defined. Values in project and local settings can be ignored, while managed settings, user settings and `--settings` are the places to move them. Claude Code 2.1.359 introduced this on January 5, 2027, for sessions run with `CLAUDE_CODE_SUBPROCESS_ENV_SCRUB=1`.